Before shipping a sandboxed menu-costing agent for catering companies, its developer needs three answers: where the caterer's token goes, in what format, and how fresh it has to be. The token is the OAuth access token that Linked billing (Claude Platform OAuth, beta) issues per customer, able to bill only that caterer.

The location is `<config_dir>/credentials/<profile>.json`, so the file takes its name from the profile. The content is a JSON object with three fields, built in Python as:

```python
body = {"type": "oauth_token", "access_token": token, "expires_at": expires_at}
```

`type` is the literal string `oauth_token`, and `expires_at` is the token's expiry time as an integer. As for freshness, a token written to this file must have more than 30 seconds left before its `expires_at`.